AWS PrivateLink works with Claude Platform on AWS, the Claude API platform operated by Anthropic and billed through AWS Marketplace. Its role is to connect a customer's VPC (virtual private cloud) to the platform's endpoint. The base URL of Claude Platform on AWS is `aws-external-anthropic.{region}.api.aws`.